When a single element of an app built by Claude is wrong, pointing at it in a picture can serve as a quick reference. Capture the artifact (the app Claude produced in the chat) as a screenshot, draw a circle around the problem spot, and upload the marked image to the conversation. Only a few words need to accompany it, for example "This part. Fix this."